Inspecting a live Convex deployment's tables, function specs, env vars and logs, and running queries and mutations against it, is possible for Claude through tools such as `tables`, `function-spec`, `data`, `run-once-query`, `logs` and `env list/set/get`. The MCP reference of the claude-automation-recommender skill, in the Claude Code Setup plugin, attributes these tools to Convex MCP, a Model Context Protocol (MCP) server, and gives this as the way to run it:

```
npx convex mcp start
```